**Questions and answers: Claude for research organizations**

These answers draw on Anthropic's Claude for Life Science Teams page.

**Can a university or nonprofit lab get a group plan?**
Yes. The Team plan for research labs is available for nonprofits and academic institutions.

**What does the Claude Team plan list?**
It lists life sciences plugins and skills, file creation, single sign-on (SSO), central billing and administration, Claude Code, and life sciences guides and docs.

**What does Enterprise add to Team?**
Enterprise brings more usage, an enhanced context window, custom data retention controls, SSO and domain capture, and a Compliance API for observability and monitoring. HIPAA-ready infrastructure is also on the list, at added cost. Usage limits apply to both plans.

**How widely has one company deployed Claude?**
Sanofi says roughly 60,000 of its employees use Concierge, its Claude-powered internal assistant, every day. Those users come from every business unit, from R&D to HR to engineering. According to Sanofi, adoption has outpaced anything it has ever deployed, and Claude's models have consistently proven the best for its highest-value work.

**What does Anthropic say Claude does for literature review?**
Anthropic calls this use case research synthesis and says hundreds of papers can be surveyed in hours instead of weeks. Claude draws findings together from PubMed, bioRxiv and proprietary databases and identifies contradictions among them. It also generates testable hypotheses with verifiable citations tailored to the team's research questions.